**Worked example: planning two workloads on Claude Fable 5.2**

A team has two jobs for Claude Fable 5.2 (`claude-fable-5-2`) on the Claude API. One is a multistep research run that ends in a finished report. The other is an assistant that answers an analyst's follow-up questions while the analyst waits.

*Step 1: read the limits.* The planning script asks the Models API, which reports a model's limits and capabilities programmatically. Claude Fable 5.2 has a context window of 1M tokens and a maximum output of 128K tokens.

*Step 2: price a run at base rates.* Suppose a research run is billed for 200,000 input tokens and 20,000 output tokens. Input costs $8 per million tokens (MTok) and output costs $40 per MTok.

| Item | Calculation | Cost |
| :-- | :-- | :-- |
| Input | 0.2 MTok × $8 | $1.60 |
| Output | 0.02 MTok × $40 | $0.80 |
| Total | | $2.40 |

*Step 3: pick an effort level per job.* The effort parameter governs thinking depth, latency, and cost on Claude Fable 5.2, and each workload should get its own level. The team keeps the Claude API default of `high` for research and tries a lower level for follow-up questions. Disabling thinking for the short questions is not possible, because adaptive thinking, where the model decides how much to think, stays on at all times on this model.

*Step 4: consider fast mode for the waiting analyst.* Fast mode gives faster output from Claude Fable 5.2 in Messages API requests. It carries premium pricing, so the base-rate arithmetic in step 2 does not describe what a fast mode request costs.